**Abandoning a thread turn that produced no complete block**

You may decide not to resume a turn that stopped before Claude completed a single block. When that happens on a message thread with the Claude API's Resumable Messages beta enabled, the turn still needs a place in the conversation history that your application maintains. Leave its entry in the history instead of skipping it. That entry is the turn's `assistant` message, and its `content` is empty.